`GET /v1/compliance/apps/chats/generated-files/{claude_gen_file_id}/content`, titled "Download a Claude-generated file", belongs to the Claude Compliance API. It downloads the binary content of a file that the assistant created via tool use. The path is the same as that of the generated-file metadata endpoint with `/content` added at the end, and `claude_gen_file_id` identifies the file to download.

```
GET /v1/compliance/apps/chats/generated-files/{claude_gen_file_id}/content
```